A forward proxy can carry traffic for the Claude Enterprise MCP tunnel stack, but only the stack's connections to Anthropic use it. Ask your network team to allow those connections. Also ask for no time limit and no size limit on the tunnel client's connections, because closing one ends the calls running on it.